**The CRM forecast warning in report-builder**

The report-builder skill in Anthropic's small-business plugin attaches a warning to its HubSpot guidance: "CRM deal values are forecasts." Two rules follow for reports that mix CRM data with accounting data. Revenue always comes from the books, meaning the accounting ledger, rather than from deal values. The report should also say which system each number came from.